Automated safety monitoring, Anthropic's fully automated check of prompts and responses for misuse, continues after Anthropic Human Review is turned off. Turning off review stops Anthropic's approved reviewers from examining what the monitoring finds, but the monitoring itself covers every workspace with Anthropic-managed storage or Enterprise Frontier Safeguards. The exception is a workspace on Legacy Zero Data Retention (ZDR), which these systems don't monitor.